**How to reserve a desk with Claude through Robin (Workplace)**

Robin (Workplace) is the Claude marketplace integration for Robin, a platform for managing desks, rooms and hybrid office schedules. These steps cover a desk reservation from search to cancellation.

1. **Search for a free desk.** Name a floor and either a day or a time window. Claude can search any floor, and amenities can be added as an optional filter.
2. **Check a particular desk.** When you already have specific desks in mind, ask whether they can be booked. If one can't, Claude gives the policy reason.
3. **Make the booking.** You can book for yourself. Booking for a colleague is possible only if you have delegate permission.
4. **Confirm.** According to Robin's listing, Claude in this integration confirms before it books, changes or cancels anything, so expect a confirmation step each time. The listing makes a related statement about planning work: Claude always shows a draft's changes before publishing them to the live floor plan.
5. **Adjust when plans change.** An existing booking can be extended, shortened, moved or cancelled.

The integration's tool names all begin with the prefix `graphql-mcp-server-`. Its desk-booking tools include these four:

```
graphql-mcp-server-find-available-desks
graphql-mcp-server-check-desk-availability
graphql-mcp-server-book-desk
graphql-mcp-server-end-or-cancel-desk-reservation
```

The requests themselves are made in plain language.